A plugin that an organization installs automatically can reappear, installed and turned on, after a Claude Desktop device moves to the Enterprise Admin Console, even though the user had removed it or turned it off. That happens on app versions below a specific release. Automatic import, which migrates users' earlier work, keeps those removal and turn-off decisions starting with Claude Desktop 20.10192.0.